A bar candidate who used to work as a software tester opens his study plan file and wants to know what is recorded about each practice sitting. The file is `study-plan.yaml`, written by the study-plan skill of the law-student plugin in Anthropic's claude-for-legal repository. Its `session_history` list holds one entry per completed session, and the skill's sample entry looks like this:

```yaml
session_history:
  - date: 2026-05-08
    subject: Evidence
    type: bar-prep-mbe
    n_questions: 10
    score: 6
    weak_subtopics: [hearsay-exceptions, character-evidence]
```

Six fields appear in the sample: `date`, `subject`, `type`, `n_questions`, `score` and `weak_subtopics`. The `type` names the kind of session, here `bar-prep-mbe`. The last field is a list, so one session can name several trouble spots, and the skill flags weak subtopics for the next scheduled session on that subject.